**Letter to a new teammate: why our Managed Agents client reads every session twice**

You asked why our Python service calls two endpoints each time it attaches to a Claude Managed Agents session. The reason is how the live feed behaves. It uses Server-Sent Events (SSE) and has no replay. When an httpx read timeout or a network blip closes the connection, the agent may keep emitting events, and the stream we open afterward carries only what is emitted from that point on.

We close that gap with the consolidation pattern, and we run it on the first connection as well as on every reconnection. It opens the stream, fetches the event history, and hands out history followed by live events, using `event.id` to drop duplicates:

```python
def connect_with_consolidation(client, session_id):
    stream = client.beta.sessions.events.stream(session_id=session_id)

    history = client.beta.sessions.events.list(
        session_id=session_id,
    )

    seen = set()
    for ev in history:
        if not ev.processed_at:
            continue
        seen.add(ev.id)
        yield ev
    for ev in stream:
        if ev.id not in seen:
            seen.add(ev.id)
            yield ev
```

Please leave the first two calls in that order. The stream must already be open when the history is fetched, so that the two overlap. Also keep the `processed_at` check. An event without that value is still queued, and the stream sends it once it is processed. Adding its ID to `seen` early would make the second loop discard it.

One more habit matters. The history lists old calls along with pending ones. Skip any call that already has a result, and skip any call that our own record shows we started. Start and answer the others. Async tools have reconnection guidance of their own, so check it before applying this rule to them.